Personal connectors in Claude Tag, the tools a user has linked to their own Claude account, don't run unattended. Scheduled routines, and anything Claude starts on its own in a Slack channel, use the connectors that an admin attached to the channel. Anthropic advises using these shared connectors for tools that are needed for unattended actions or for actions that the entire channel relies on.